A general counsel evaluating tools for her team asks two things. Can this one simply recite a state's release rules, and does a clean review mean the company will not be sued?

The termination-review skill in Anthropic's employment-legal plugin answers no to both in its list of what it does not do. It does not state release or jurisdiction rules from memory: "every rule is researched and cited at the time of review." Final-pay timing, required notices and release consideration periods are looked up for the specific situation, and each citation is tagged with its origin, such as `[Westlaw]` or `[web search — verify]`.

Nor does the skill guarantee that no lawsuit will follow. By its own account, "It reduces the risk by catching the obvious problems." Her team should read a clean result as a check for such problems, subject to attorney review.